# Code review: a managed telemetry configuration for Claude Code

An administrator proposes these managed settings for OpenTelemetry export, targeting Claude Code v2.1.217 or later on machines that don't export to the Enterprise Admin Console's collector:

```json
{
  "env": {
    "CLAUDE_CODE_ENABLE_TELEMETRY": "1",
    "OTEL_EXPORTER_OTLP_PROTOCOL": "grpc",
    "OTEL_EXPORTER_OTLP_ENDPOINT": "https://collector.example.com:4317",
    "OTEL_EXPORTER_OTLP_HEADERS": "Authorization=Bearer example-token"
  }
}
```

**Blocking: the exporter selectors are missing.** The goal is for every developer's metrics and logs to reach this collector. Claude Code keeps developer-set values for `OTEL_METRICS_EXPORTER`, `OTEL_LOGS_EXPORTER`, and the beta `OTEL_TRACES_EXPORTER` even when the destination is locked. A developer could still switch off a signal (one kind of telemetry) or send it to the console exporter. Lock the selectors by adding them, and if you use more than one admin source, check how the `env` block merges:

```json
"OTEL_METRICS_EXPORTER": "otlp",
"OTEL_LOGS_EXPORTER": "otlp"
```

**Approved: protocol.** With the generic protocol managed, any per-signal protocol from a developer, such as `OTEL_EXPORTER_OTLP_LOGS_PROTOCOL`, is discarded at startup.

**Approved: credentials.** Managing `OTEL_EXPORTER_OTLP_HEADERS` strips all developer-set endpoint variables, whether generic or per-signal, so this token can't be delivered to a collector you didn't pick. `OTEL_EXPORTER_OTLP_CLIENT_KEY` and `OTEL_EXPORTER_OTLP_CLIENT_CERTIFICATE` trigger the same removal, and each also clears the developer's per-signal versions of itself.

**Tell the team: per-signal headers.** Ordinarily a variable like `OTEL_EXPORTER_OTLP_METRICS_HEADERS` is combined with the generic headers for that signal and doesn't replace them. Under this configuration, developer-set per-signal headers are removed, so anyone relying on that merge from their own shell will lose it.